**Q: We're evaluating the Claude API. Does the Claude Console have somewhere to play around with Claude, or is it only for admin things like keys and billing?**

It has both. The Workbench is the part of the Claude Console where users can experiment with Claude. It sits alongside the administrative functions you mentioned: creating API keys for the Claude API, adding users to your team, and setting up billing.

To reach the Workbench, your organization creates a Claude Console account, which is the route for organizations interested in building with the Claude API. Access to the API is subject to Anthropic's Commercial Terms of Service.